A single list called `pendingStuff` has grown tangled inside an orchestra's rehearsal scheduler. It mixes agent requests that the stage manager okayed with requests that are already settled, and the C# code can't tell which is which. An event loop for Claude Managed Agents (beta) keeps these apart in two collections for custom tool calls, the tools that the client runs.

```csharp
Dictionary<string, BetaManagedAgentsAgentCustomToolUseEvent> approved = [];
HashSet<string> closed = [];
```

The dictionary, keyed by call ID, holds calls that the client allowed and that are waiting for the server to echo the confirmation. It stores the whole event, so the name and input are still available when the time comes to run the tool. The set needs IDs only: it records calls that already have a result, so the loop skips them. That matters because the server's result can arrive before the call itself.